"What haven't we asked about that we should?" is the question that should always close a due diligence meeting. Before that point, the interviewer starts with open-ended prompts, lets management speak and then pursues the details. Leading phrasing such as "isn't it true that..." is avoided in favor of neutral wording, and the interviewer writes down body language and levels of confidence alongside what is said. This guidance comes from the dd-meeting-prep skill in Anthropic's anthropics/financial-services repository.